**Q: What does Temper actually do in Datadog's Helix dark factory?**

Helix is Datadog's Kafka-comparable streaming service, and a dark factory is a process where agents keep working without humans on the virtual factory floor. Temper, Datadog's kernel that verifies and deploys specifications written by agents, plays three roles there.

First, it is the agent control plane for managed agents, covering sessions, roles, work queues and lifecycle. Second, it is the tool-builder layer, which lets agents bridge software development lifecycle (SDLC) tooling such as Git, CI and deployment with small Temper apps. Third, it is the Helix control API, the lifecycle surface around the data plane that exercises the workload.